While reviewing telemetry from a service that launched Claude Code through the SDK, Wei noticed that the first few events of a run often had no account details attached, while later events did. His dashboards therefore filed those early events under an unknown user.

The cause was a race condition: early telemetry events could go out before account metadata was available. Claude Code 2.1.51 (February 24, 2026) added three environment variables so that SDK callers could provide account info synchronously, which eliminated the race:

- `CLAUDE_CODE_ACCOUNT_UUID`
- `CLAUDE_CODE_USER_EMAIL`
- `CLAUDE_CODE_ORGANIZATION_UUID`

Wei moved the service to 2.1.51 or later and had it set the account UUID, the user email and the organization UUID in those variables when starting each run, so the information was present for the earliest events too.